**Model name as a constant in Ruby?**

*I dislike magic strings. Can a structured outputs call in the Claude Ruby SDK pick its model without a quoted ID?*

Yes. The `model:` argument of `client.messages.create` accepts a constant, and Claude Opus 5.6 is `Anthropic::Model::CLAUDE_OPUS_5_6`:

```ruby
class Output < Anthropic::BaseModel
  required :title, String
end

message = client.messages.create(
  model: Anthropic::Model::CLAUDE_OPUS_5_6,
  max_tokens: 1024,
  messages: [{ role: "user", content: "suggest a book title" }],
  output_config: { format: Output }
)
```

Two similar names appear in this request, so keep them apart. `Anthropic::Model::CLAUDE_OPUS_5_6` chooses which Claude model answers, while `Anthropic::BaseModel` is the parent class for the output shape that goes in `output_config`. `claude-opus-5-6` is among the models that support structured outputs.